**In review** is the status a Linked billing app (Claude Platform OAuth, beta) shows after you submit it to Anthropic. Test users, the people you named as able to link their organizations before the app is live, keep their connections throughout. You can also go on adding and removing them, and both points still hold after a **Not approved** result. Once the review ends, the result appears on the app's page in the Claude Console, and Anthropic usually emails it to whoever published the app.